**Ten tools for removing accounting records through Claude**

Removing accounting records is the subject of ten tools in one Claude marketplace listing. Client and supplier records match `delete_client`, `delete_clients_bulk` and `delete_supplier`. For documents there are `delete_document` and `delete_document_line`, and for money and journal records there are `delete_expense`, `delete_income` and `delete_journal_entry`. The set is completed by `delete_message` and `delete_product`. The plugin that lists these ten deletion tools is stub, the accounting plugin for Claude on claude.com.